**Q: As a production engineer, I want to know how morning-plant-pulse labels parts it can't compare to plan, and what it does with a missing OEE component.**

In the `today` key of `pulse_model.json`, from the morning-plant-pulse skill of the Claude for Manufacturing plugin, each part's `status` serves as its label. The four values are `comparable`, `not comparable, unit conflict` (which shows no variance), `held out` and `no output recorded`.

A null component of OEE (overall equipment effectiveness), whether availability, performance or quality, is reported as not computable with its `why_not`, never as 1.0. In the `periods` roll-ups, a day whose output for a part is an unresolved duplicate is left out of that part's totals for the day, the week (Monday to Sunday, to date) and the month (the 1st to the day).